When a Zoom integration stops working, one task is to work out which layer of the integration is the one that fails. The Zoom Plugin, kept at `partner-built/zoom-plugin` in anthropics/knowledge-work-plugins, gives that isolation work a dedicated entry skill, and the file that defines it is `skills/debug-zoom/SKILL.md`.